**From unstructured input to agent-ready work at Asana**

At Asana, work passes through a structuring stage before AI agents act on it. As of Anthropic's September 29, 2026 article on the company, Claude was the default AI tool for Asana employees, connected to the platforms they work in, including Google Drive, Slack, and Asana itself.

Chief Product Officer Arnab Bose described the raw material of a person's day as unstructured data: an idea, a conversation in Slack, a meeting recording in Zoom, a Databricks report, information from Google Docs. "They talk it through with Claude, and then they can pump all of that into the structure that Asana provides with projects and tasks," he said.

The article turns this pattern into a three-part practice. A person starts with their own ideas and brings scattered pieces to Claude. Next comes debate and discussion, with Claude as a thinking partner until the next steps are clear. Actionable items then go into projects and tasks in the Work Graph, Asana's map of tasks, projects, goals, and conversations, where agents and colleagues can pick them up.

With that structure in place, agents can act using persistent memory, their own credentials, and shared context. Anthropic first described these three capabilities in "Building effective human agent teams," the opening post of its series on human-agent teams.

The agents that pick up the work are organized by role or type of work, such as project manager, work intake specialist, insights analyst, content writer, campaign analyst, or campaign coordinator. Each arrives with pre-built skills drawn from Asana's research into how customers do that work, along with integrations such as HubSpot or a document drive. Humans design the teams they work on, and every Asana employee gets a list of recommended agents.